**MCP prompts as reusable components**

Prompts in the Model Context Protocol (MCP) are reusable and parameterized. A prompt is defined in the server as a set of user and assistant messages, and each request can supply arguments that customize its content. A "format" prompt with a `doc_id` parameter, for example, works for whichever document ID is passed in. Such prompts can be shared across different clients and use cases, which makes the MCP server more versatile.